**Is a leftover `apiKey` harmless if I also pass `credentials`?**

*We have an old `apiKey` option lingering in our TypeScript client setup next to `credentials`. I figured the SDK sorts it out.*

In `@anthropic-ai/sdk` v1 (Claude API version `2026-10-21`) it throws instead. Any two or more of `apiKey`, `authToken`, `credentials`, `config`, and `profile` given to `new Anthropic()`, or to one `withOptions()` call, produce a `TypeError`. Values of `null` or `undefined` aren't counted.

The v0 behavior may also surprise you: the key was sent and `credentials` was ignored. If `credentials` is what you want to authenticate with, remove the key:

```typescript
// v0 sent the key; v1 throws a TypeError
// const client = new Anthropic({ apiKey, credentials });

const client = new Anthropic({ credentials });
```